**Fewer CloudTrail sign-ins than AWS requests from Claude Tag**

Several threads in one Slack channel can call AWS through a Claude Tag role connection while CloudTrail shows only one sign-in. Claude may keep using the credentials from that sign-in for most of their one-hour life, so requests and sign-in events don't line up one to one. Repeated 403 answers from AWS lead Claude to sign in afresh within roughly five minutes. The Claude session that performed a given sign-in is identified by an opaque ID, which is the role session name.